**I'd like Claude to search the web, fetch pages and run code in a sandbox, but I really don't want to build any of that myself. Is there an option in the Claude API?**

Server-executed tools cover all three: `web_search`, `web_fetch` and `code_execution` for the code sandbox. Anthropic handles execution, so your application reads results instead of producing them. You enable the tool in your request and never construct a `tool_result` block for it. The response includes `server_tool_use` blocks that show what ran and what came back. Usually execution has finished by the time you see them. The main exceptions are a paused loop (`pause_turn`) and a turn where Claude also calls a client tool that your code runs.